The `review-pr` command, defined in `.claude/commands/review-pr.md` in the repository anthropics/claude-code-action, declares its allowed tools in the frontmatter block at the top of the file:

```
allowed-tools: Bash(gh pr comment:*),Bash(gh pr diff:*),Bash(gh pr view:*)
```

Each of the three entries is a GitHub CLI (`gh`) command run through Bash: `gh pr comment`, `gh pr diff` and `gh pr view`. All three belong to the `gh pr` group and appear on a single comma-separated line.